**Q: srt's allowlist matches on names, so whoever runs DNS for an allowed domain decides where it points. I believe srt checks the resolved IP for that reason. Is that so?**

That is the purpose of the resolved-address check in Anthropic Sandbox Runtime (srt). The allow and deny lists match by name, while whoever controls a permitted name's DNS, or any label under a permitted wildcard, controls what it resolves to.

Before dialing an allowed hostname directly, the proxy resolves it once and drops any address in a denied set, which includes loopback and link-local addresses among others. It then connects to a surviving address. There is no second lookup, so the address that passed the check is the one dialed.